Claude Models on Google Cloud (Anthropic managed) and Claude Models on Google Cloud (Google managed) have identical token counting support. On each, the feature is Available for the Messages API and covers all models. Token counting determines the number of tokens in a message before it is sent to Claude, and the result is an estimate that can differ by a small amount from the input tokens actually used when the message is created.